If a subagent in a Claude Managed Agents multiagent session (beta) ignores configuration that was overridden for the session, check how it was put on the roster. An agent listed by ID, either as a string or as a `{type: "agent", id}` reference, keeps the configuration it was created with in every case. Only the coordinator, which does the delegating, and its `self` copies pick up the changes made by creating the session with `agent_with_overrides`.